# Annotated script: stepping an IP allowlist toward a target (Python SDK)

One write to the Claude Admin API's IP allowlist (beta; the SDK sends the `admin-ip-allowlist-2026-10-22` header) may add and remove at most 450 ranges in total. More returns 400 `ip_allowlist_too_many_changes`. This function saves one batch per call and finishes all additions before any removal.

```python
import anthropic

client = anthropic.Anthropic()

def step(state, target):
    current = set(state.ip_ranges)
    adds = sorted(target - current)
    if adds:
        room = 1000 - len(current)
        if room <= 0:
            raise RuntimeError("List is full: free up room first")
        new = current | set(adds[: min(450, room)])
    else:
        new = current - set(sorted(current - target)[:450])
    return client.beta.organization.ip_allowlist.update(
        ip_ranges=sorted(new),
        ip_ranges_version=state.ip_ranges_version,
    )

state = client.beta.organization.ip_allowlist.retrieve()
```

**Inputs.** `target` is a set of ranges in the normalized form that the API returns, and it covers the address running the script. Each saved list takes effect, so that address must be in every one.

**Looping.** Pass each response back as `state` until its ranges equal `target`. If a range being removed is in use, wait about 15 minutes after the additions, confirm that traffic works from the new range, and move the traffic first.

**The full-list check.** At 1,000 ranges, old and replacement ranges can't coexist. A person decides which unused ranges to remove or which to combine into a broader one.

**Failures.** A refused write leaves the list untouched. A timeout, a 503 or an automatic retry leaves doubt, because an earlier attempt may have been saved. Pause a few seconds, call `retrieve()`, and continue from the result. Repeating a saved write changes nothing unless something else altered the list. A 409 `ip_allowlist_version_mismatch` also calls for a fresh read.